**A 400 error for a model behind a Claude apps gateway**

When a Claude Code session that signed in with `/login` to a Claude apps gateway requests a model outside what the developer's policy grants, the response is a 400. This can occur before the developer chooses anything, since the model the session starts on is covered as well. The same policy explains a shortened `/model` picker, which shows only the models in the policy's `availableModels` allowlist.